The intake interview of `/litigation-legal:matter-workspace new <slug>`, in the litigation-legal plugin of Anthropic's claude-for-legal repository, covers seven items:

1. Client: the party represented, or the internal business unit if in-house.
2. Counterparty: the other side, possibly several.
3. Matter type.
4. Confidentiality level.
5. Key facts, in 2–5 sentences.
6. Matter-specific overrides to the practice playbook.
7. Related matters, given by their slugs.

A slug is the lowercase, hyphenated name that identifies a matter's folder.